Why would an activated but still unused Amazon S3 bucket be turned away from a workspace? One cause, in Enterprise Frontier Safeguards (beta) on Claude Platform, is that its default encryption key is no longer the one it had when you activated it. Anthropic rechecks the bucket at attach time and refuses the request. For some setups the way forward is a new bucket made with the setup file, and a second registration of the old one is ruled out. Those are the setups whose IAM roles carry fixed names like `anthropic-efs-ingest`.